`cannot be used as an advisor in a request that uses async tools` is a 400 error from the Claude Messages API. Its cause is an advisor tool whose `model` doesn't support async tools, in a request that uses them. Set that `model` to an advisor model with async tool support, or remove the advisor tool from `tools`. When `messages` contain thinking blocks, both changes can fail the prefix check. Removing the advisor tool also comes with conditions of its own.